**Archived my agent. Do I still have to deal with its transcripts?**

*I retired a Claude Managed Agents prototype with this Python SDK call and thought of it as cleanup:*

```python
archived = client.beta.agents.archive(agent.id)
```

Yes, the transcripts are a separate job. In Claude Managed Agents (beta), a session is a stateful resource, and its transcript persists until you delete it. Removing a transcript is something you do yourself.

Your call acted on the agent, the reusable configuration that sessions reference by ID. Archiving makes that agent read-only and can't be undone. New sessions can no longer reference it, while existing sessions continue to run. For any transcript that you don't want to keep, delete it explicitly.